The advanced hooks reference, `references/advanced.md`, belongs to the hook-development skill of the plugin-dev plugin in Anthropic's `anthropics/claude-plugins-official` repository. Among its examples of Claude Code hook scripts are two groups of three patterns each. The first group connects hooks to external systems through Slack notifications, database logging and metrics collection. The second group covers security and consists of rate limiting, audit logging and secret detection. Each of the six patterns is written as a Bash script.